Whether a peer comparison is about valuation, efficiency or growth, whether it is meant for an investment committee (IC), a board or quick reference, and whether the user prefers a particular format or template are all settled before the analysis gets built. Claude is instructed to ask about these three points, covering the key question, the audience and the format, by the `/comps` slash command for comparable company analysis in Anthropic's GitHub repository anthropics/financial-services.